**Troubleshooting: spans are missing from a Claude Managed Agents trace**

This entry covers OpenTelemetry tracing of Claude Managed Agents sessions, which is available for all models on the Claude API, Claude Platform on AWS, and Claude Models on Google Cloud (Anthropic managed). A span is one step in a trace, and a turn span (`anthropic.session.turn`) covers one agent turn.

*Server spans arrive, but no client spans do.* The API emits the SERVER span for each Sessions API request. The CLIENT span above it, such as `anthropic.sessions.events.send`, `anthropic.sessions.events.list` or `anthropic.sessions.events.stream`, comes from the Anthropic SDK in your application. Set up SDK tracing to get it.

*A turn stops at `requires_action` and nothing shows the tool running.* That stop reason is expected when the model asks for a custom tool. The SDK's session tool runner executes the tool and posts the result with `sessions.events.send`, which begins another turn. The execution appears as `anthropic.custom_tool_use <tool name>`, an SDK span, so it also depends on SDK tracing.

*Later turns are absent from the trace.* Look in other traces. One session can span several of them, for example when a later request was sent from a new root trace. Group spans by `anthropic.session.id` across traces to collect the whole session, including every thread when multiagent orchestration is on.

*A request left no spans anywhere.* Span delivery is best effort, so some spans may never arrive. The caller may also have turned off the sampled flag in its `traceparent` header, which leaves that request's spans out. For both reasons, spans are not a complete record of API usage.